**`allowManagedPermissionRulesOnly` and Cowork sessions**

`allowManagedPermissionRulesOnly` is a Claude Code managed setting that limits which permission rules from outside managed settings apply, and it affects Cowork in the Claude Desktop app. Cowork sessions run on Claude Code, with allow rules that Cowork supplies for their working folders, such as the folder the user connects. Once the key is set, file edits in those folders lose their pre-approval. If the Cowork session is one that asks before edits, Cowork can't show the permission prompt. Claude then reports each write as blocked, giving a protected location or a path outside the connected folder as the reason.